**Why do I see two different word counts for a million Claude tokens, 750k in one place and 555k in another? Is one a typo?**

Both are correct, and they describe different tokenizers. A tokenizer is what turns text into tokens, and the current one arrived with Claude Opus 4.7. With it, 1M tokens holds roughly 555k words, or 2.5M Unicode characters. Claude models from before Claude Opus 4.7 fit about 750k words into 1M tokens. For Claude Opus 4.8, use 555k. You may also meet a third rule of thumb, that 200k tokens is roughly 150k words. That is the same ratio as 750k words per 1M tokens, so don't scale it up to size a Claude Opus 4.8 prompt.